A team writing an expense-splitting bot in Java prints Claude's messages and sees a call to `calculate_sum`, a string that appears nowhere in their code. They also cannot find where to type a name for their tool. Both puzzles have one answer in the Anthropic Java SDK's tool runner, the beta helper that runs tools on Claude's request and sends results back.

The SDK takes the tool name from the input class, converting the class name to snake case (lowercase words joined by underscores). A class called `CalculateSum` therefore produces the tool `calculate_sum`:

```java
@JsonClassDescription("Add two numbers together")
static class CalculateSum {
    public double a;
    public double b;
}
```

Once `CalculateSum.class` is handed to `BetaRunnableTool.of`, the generated definition contains `"name": "calculate_sum"`. Choosing the class name is how the team chooses the name that Claude sees, so it should describe the action.